A developer working on a QuickBooks integration may need to create or update a workspace or app, read or confirm one, deal with credentials and `properties_id`, register a redirect URI, or address a redirect URI mismatch. The Claude marketplace listing for the Intuit Developer plugin assigns these uses, among others, to the component that builds or integrates QuickBooks through the Intuit Developer Platform, `build-quickbooks-app`.